**Briefing: jurisdiction and thin research results in SaaS reviews**

*Subject.* How the saas-msa-review skill, in the commercial-legal plugin of Anthropic's claude-for-legal repository, handles law that varies by place.

*The issue.* According to the skill, several SaaS terms depend on jurisdiction: auto-renewal notice requirements, price-escalation caps, data-portability mandates and subprocessor rules. It says that California, New York and EU rules diverge materially, and that some states have auto-renewal statutes overriding private contract terms.

*What gets flagged.* The team's playbook positions, kept in the commercial-legal CLAUDE.md, assume the governing law recorded in that file. Claude is therefore told to raise a flag in two situations: the agreement selects another governing law, or the deal spans jurisdictions with statutory overrides, such as EU-based users or California consumers. In either case the analysis may not transfer as written.

*When research comes up short.* The skill's rule is called "No silent supplement." It applies when the configured legal research tool (Westlaw or a firm platform) returns few or no results for a statutory override that might bear on the deal, such as an auto-renewal statute, a data-portability mandate or a consumer-protection rule. Claude is to report what the search found and stop. Filling the gap from web search or model knowledge without asking is prohibited.

*The choice put to the user.* Claude lists four options:

1. Broaden the search query.
2. Try a different research tool.
3. Search the web, with results tagged `[web search — verify]` and checked against a primary source before anyone relies on them.
4. Flag the point as unverified and stop.

Whether to accept lower-confidence sources is a lawyer's decision.